Porting cost-tracking code for Claude Managed Agents (beta) from one SDK language to another means renaming the usage fields. The snake_case names in the JSON, `list_cost` for list-rate cost and `active_seconds` for active time, become camelCase in Java and PHP: `listCost` and `activeSeconds`. Go and C# start with a capital letter, giving `ListCost` and `ActiveSeconds`, and in those two languages the session's usage and budget objects are named `Usage` and `Budget`.